A crossword app uses Claude to write hints for stuck solvers. Its developer wants to try three test cases "just to see," although the puzzle editor has not decided whether a hint that reveals the first letter counts as a failure.

Those three cases are a pilot of an eval: input examples, a way to run the app on each, and a way to grade each output. The `/claude-api build-eval` workflow treats even a small pilot as off limits until two conditions are met. Open design questions, such as this rubric rule, must be settled, and the eval's owner must give an explicit OK before the first paid call.

Moving quietly from "let's refine the rubric" to "I ran it" costs trust faster than it costs tokens. The developer gets the editor's ruling on first letters, asks whether to start, and waits for a yes.